A farming cooperative publishes a planting calendar each season and uploads it from Java so that members can ask Claude about sowing dates. The developer wants each calendar to lapse on its own after six months, and perhaps to extend that if the harvest runs late.

The Claude Files API supports a lapse date through `expiresInSeconds` on `FileUploadParams`, but neither wish fits its rules. The value is a whole number of seconds from 3,600 (1 hour) to 7,776,000 (90 days), counted from the upload, so six months is out of range. The expiry also can't be changed later, which rules out an extension.

```java
FileUploadParams.builder()
    .file(Paths.get("/path/to/doc.pdf"))
    .expiresInSeconds(7776000L)
    .build();
```

Ninety days is the longest setting available. Expiry isn't a guaranteed-deletion control for data handling. The upload goes through `client.files()` with no beta header, on Java SDK 2.56.0 or later.